# Session Events in the Zoom Plugin's cobrowse-sdk Skill

Anthropic's knowledge-work-plugins GitHub repository includes a partner-built Zoom plugin, kept in the directory `partner-built/zoom-plugin`. Its README describes it as "a Claude plugin for planning, building, and debugging Zoom integrations." According to that README, the plugin helps a developer choose the right Zoom surface, shape an implementation, debug failures, and reach the right Zoom references without reading the whole documentation tree first.

One of the plugin's skills is named `cobrowse-sdk`, and among its examples is a short page titled Session Events, found at this path:

```
partner-built/zoom-plugin/skills/cobrowse-sdk/examples/session-events.md
```

The page gives a single instruction: "Use SDK session events to track lifecycle transitions and update your UI accordingly." A lifecycle transition is a point at which a session moves from one stage to another, and a session event is the SDK's signal about the session. The advice therefore has two parts. An application first follows the SDK's session events to learn when the session has changed stage. It then changes its user interface so that the screen reflects that change.

The Session Events page lists no event names and contains no sample code. It refers the reader to two other documents, labeled "API (official)" and "Features (official)". This matches the routing role that the README gives the Zoom plugin as a whole: the example page states the approach in one sentence and points to official references for further reading.